**Cache reads on the very first run**

Tomás, a finance-systems engineer, ran his Python Claude Agent SDK agent twice to measure prompt caching. He suspected a bug, since the first run already reported cached tokens. A published example showed the same pattern. The Claude Cookbook notebook "Migrating from the OpenAI Agents SDK" (March 9, 2026) sent the query "Coffee, $6" twice with the same `ClaudeAgentOptions`, opening a new `ClaudeSDKClient` context each time:

```
Run 1: cache_creation=38728  cache_read=66272  input=    4
Run 2: cache_creation=  659  cache_read=95025  input=    4
```

There, `cache_creation_input_tokens` fell from 38,728 to 659, `cache_read_input_tokens` rose from 66,272 to 95,025, and `input_tokens` stayed at 4. Run 1 showed reads because earlier calls with the same options had warmed the cache. From a cold start, the first run would be mostly cache creation and the second mostly cache reads. Creation doesn't reach zero on repeats, because the tool-calling loop makes several API requests per query, each extending the cached prefix.